Three weeks into examining a target, a managing director hears about problems in scattered emails and cannot tell which ones threaten the deal and which only affect the price. The fourth step of the `dd-checklist` skill, part of the private-equity plugin in Anthropic's anthropics/financial-services repository, is a red flag summary. It tells Claude to maintain a running list of the red flags discovered during diligence.

Each entry records five things: what was found, which workstream it belongs to, its severity, the mitigant or path to resolution, and the impact on valuation or deal terms. Severity takes one of three levels: deal-breaker, significant or manageable. The severity field separates the deal-breakers from the rest, and the impact field shows what each finding means for price or terms. Red flags also appear on the skill's summary dashboard.